`metadata` gives an AI security server nothing to depend on. In the Inference hooks prompt frame (Claude Enterprise only), which Anthropic posts to that server for a verdict, the field is a reserved extension map from string keys to string values, and today it is sent as `{}`. Server code should work whether the field is missing, present, or filled with keys it has never seen.